**Q: How do I order FHIR search results, descending included?**

Use the search modifier `_sort`. A search modifier is an extra URL parameter that changes how results come back. The pagination reference in the fhir-developer skill, one of the skills in Anthropic's Claude for Healthcare plugin, says that `_sort` sorts by field and that a `-` prefix on the field name selects descending order. Its example names two fields, separated by a comma:

```
_sort=-date,name
```

In that value, `date` carries the `-` prefix and is therefore sorted in descending order, while `name` is written without the prefix.